Disputed refusals arise under a specific condition: an application tells Claude Opus 5.6 that a request was refused and then continues the conversation. A refusal here means that a safety classifier declined the request and the response carried `stop_reason: "refusal"`. Once informed, Claude Opus 5.6 might comment that the refusal looks mistaken. Anthropic provides suggested wording for describing a refusal, and using it reduces these comments.